**Should my verifier use an allowlist or a denylist when it filters Activity Feed fields for the Access Transparency log?**

Use an allowlist. Each leaf version in the transparency log (beta) is a fixed set of fields, and whatever the feed serves outside that set is ignored when you rebuild the leaf. Workspace identifiers show why the exact names matter: `workspace_id` is in the set and gets hashed, while `workspace_uuid` is not and drops out. `transparency_log_leaf_index`, the integer that points to the event's position in the log, drops out too. Those two are examples, so a denylist naming only them would let any other extra field through.

```python
V1_FIELDS = {"id", "type", "created_at", "accessed_at",
             "organization_id", "organization_uuid", "workspace_id",
             "accessor_department", "reason_code", "actor",
             "resource_details"}
V2_FIELDS = V1_FIELDS | {"user_profile_id"}
```